Changes in cost and latency, more than a higher score, are what a team should expect from optimizing a Claude API application against an eval whose baseline is already near 95% or above. That work has value, but the people waiting for results should hear beforehand that those are the numbers likely to shift. Claude Platform's eval health checklist attaches this warning to its difficulty headroom check and applies it to any hillclimb, the round-by-round tuning of a prompt or configuration against an eval, that starts from so high a baseline.